# Exercise: sort seven services for a Claude Tag Bundle

An operations team wants Claude to reach seven services from Slack. A Claude Tag Bundle can hold credentials for outside services, and the team's own systems can add them and rotate their secrets with the Claude Tag API. That API is in beta (header `experimental-claude-tag-2026-10-21`) and available only to Claude Enterprise organizations.

Decide how to connect each service, then compare with the answer column.

| Service | What the team has | Answer |
| --- | --- | --- |
| Shipping API | A token sent in an HTTP header | `bearer` credential |
| Legacy inventory system | A username and password | `basic` credential |
| Google Cloud project | A service account's key file | `gcp_service_account_key` credential |
| Partner API | A private key for the OAuth 2.0 JSON Web Token (JWT) bearer flow | `oauth2_jwt_bearer` credential |
| Ticketing tool | An OAuth sign-in | A connector, added to the Bundle in claude.ai |
| Public status feed | Nothing, since it is open | Allow its host |
| Source code | A GitHub repository | Add the repository to the Bundle |

The first four rows cover every credential type that the API can add. The OAuth rows need care: a private key for the JWT bearer flow is a credential, while an OAuth sign-in or a client secret calls for a connector.

For the four credential rows, use happens at request time. When Claude calls a covered host over HTTPS, for example with `curl` in a channel where the Bundle is attached, Claude Tag allows the call. It then adds the secret or an access token that it gets with the secret.